Priya is a freelance developer building a booking site for a climbing gym. The client has chosen Checkout.com for payments, and she has never connected to it before. She has to pick a way to integrate, and she wants one that fits this kind of site and the technologies she already works with.

The Checkout.com MCP, offered as a plugin in the Claude marketplace, has a tool for onboarding guidance called the Guide tool. It appears in the plugin's tool list as `developer-documentation___guide`. According to the listing, users can ask their AI agent to use the Guide tool to help choose the best integration path for their use case and tech stack.

So Priya tells her agent about the gym's bookings and her stack, and asks it to use the Guide tool to help her choose.